`qbo_payroll_get_company_last_payroll_run` is the call that the month-end-prep skill, in Anthropic's Small Business plugin, names for QuickBooks Payroll in its payroll cross-check. Claude uses it for the most recent payroll run. Any earlier runs in the month being closed are taken from the payroll summary export instead. The skill attaches a caution to this instruction: "Confirm before the first close."